**`max_tokens` cutoffs, empty responses and where the next result goes**

`max_tokens` can cut a Claude response off in the middle of a tool call, and a response can also be empty. An application on the Claude Messages API might leave either kind out of `messages`. With async tools, which deliver slow tool results later, this decides where the next result belongs: the `user` message sent last still ends `messages`, so the new `tool_result` goes into it. A message can contain only one result for each call, so the application checks what that message already holds for the call.